`ResultError` in the Python Agent SDK (`claude-agent-sdk`, 0.2.140 or later) is raised when a run ends with an error result message, and it copies that message's fields onto its own attributes: `subtype`, `errors`, `result`, `api_error_status`, `terminal_reason`, `session_id` and `data`. The `errors` list is empty when the message reported none, and `data` holds the raw payload. Code can branch on these values without parsing message text.

```python
class ResultError(ProcessError):
    subtype: str | None
    errors: list[str]
    result: str | None
    api_error_status: int | None
    terminal_reason: str | None
    session_id: str | None
    data: dict[str, Any]
```